`@claude review stop` ends a pull request's subscription to push-triggered reviews in Code Review, Claude's managed GitHub review service. `@claude review off` and `@claude review pause` are equivalents. The command neither starts a review nor cancels one that's already running, and Claude answers with a comment instead of a check run. It's meant for a pull request subscribed with `@claude review always` in a repository set to **Manual** or **Once after PR creation**, once each push no longer needs a review.